**Underestimating edge cases**

Developers tend to guess too low when they estimate how many edge cases real users will run into. As a result, even a prompt meant for a serious application on the Claude API often receives less testing than it needs. The shortfall usually takes one of two forms, a single trial or a few trials followed by small adjustments, and both are common testing traps for engineers who write prompts.